An agent that works on a codebase over many turns can treat commits as checkpoints and recover its work from them later. Making such a commit takes an ordinary shell line, for example `git status && git add . && git commit -m "message"`. Claude does not execute that line itself. It requests the command, and the developer's application runs it, by way of the bash tool in the Claude API.